**Q: I'm new to Anthropic's financial-services repo. What does the first task of the initiating-coverage skill do, and do I need a financial model ready before I start it?**

You don't need a model or anything else prepared. Task 1, called Company Research, belongs to the initiating-coverage skill in the equity-research vertical plugin of the GitHub repository anthropics/financial-services. It is fully independent, and its only input is a company name or ticker symbol. From there it researches five things: the company's business, its management, its competitive position, its industry and its risks. The result is a Company Research Document of 6,000-8,000 words. The repository describes what its agents produce as draft analyst work product, meant for review by a qualified professional.